**Q: Once a ticket is resolved, Claude's Customer Support plugin has nothing more to do with it, correct?**

That is mistaken, because resolved tickets are the input for one of its features. The Customer Support plugin for Claude can turn resolved issues into knowledge base articles, and the stated purpose is to reduce future ticket volume. The `/kb-article` command handles this step: it creates self-service content from resolved cases. Self-service content is material that customers can consult to find an answer on their own, so a problem solved once in a ticket can be written up for others who run into it later.